**Handover note: the invoice-checking agent (Managed Agents, PHP SDK 1.0.0+)**

You are inheriting a service built on Claude Managed Agents, which is in beta. It passes data across the session boundary in two places, one at the start and one during the run.

*Inbound: the invoice export.* The upload uses `$client->files`, with no `beta` in the path. The session that mounts the file is created on `$client->beta->sessions`. The file ID connects the two calls, and `mountPath` sets where the file is mounted.

```php
use Anthropic\Beta\Sessions\BetaManagedAgentsFileResourceParams;
use Anthropic\Core\FileParam;

$file = $client->files->upload(
    file: FileParam::fromResource(fopen('data.csv', 'r'), contentType: 'text/csv'),
);

$session = $client->beta->sessions->create(
    agent: $agent->id,
    environmentID: $environment->id,
    asyncTools: ['type' => 'enabled'],
    resources: [
        BetaManagedAgentsFileResourceParams::with(
            fileID: $file->id,
            mountPath: '/data.csv',
        ),
    ],
);
```

*Mid-run: our ledger lookup.* This is a custom tool, so our code runs it when an `agent.custom_tool_use` event arrives. Read the event's `evaluated_permission` first. An `ask` has to be confirmed before the lookup executes, and a `deny` is left unexecuted and unanswered. Once the tool has run, the reply looks like this:

```php
// $event is the agent.custom_tool_use event
$client->beta->sessions->events->send(
    $session->id,
    events: [
        [
            'type' => 'user.custom_tool_result',
            'customToolUseID' => $event->id,
            'content' => [['type' => 'text', 'text' => 'Invoice 118 matches the ledger.']],
        ],
    ],
);
```

Keep two details intact when you edit that block. The linking key is the camelCase `customToolUseID`, and its value is the ID of the tool-use event. The output travels as a list of content blocks under `content`.